**Q: We've got years of recordings sitting in S3. My understanding is that Zoom's Scribe can work through an archive like that in the background, not just handle single uploads. Is that right?**

Yes. The Scribe Transcription Pipeline use case in the partner-built Zoom plugin for Claude (GitHub repository anthropics/knowledge-work-plugins) names S3 archive transcription in the background as one of three jobs that Zoom AI Services Scribe suits. The other two are transcribing one uploaded file that should be handled immediately, and post-processing exported media files into searchable transcript data. All three start from media that already exists as a file or storage object, which is the plugin's condition for choosing Scribe.